**Q: Can I drop the Browser Toolset Quickstart straight into production? I assumed it was a ready-made driver.**

That assumption is mistaken: the Browser Toolset Quickstart shows the interface and is not production code. Found in Claude Quickstarts (GitHub repository anthropics/claude-quickstarts), it is the minimal example of Claude's browser toolset, `browser_toolset_20260801`, over the Chrome DevTools Protocol (CDP). It comes in Python and TypeScript and has three parts: a small driver for one Chromium tab over CDP, a script that runs that driver with the tool runner, and a script that exercises the driver without a model.